A lab coordinator asks her institute's developer for the spreadsheet that was referenced in a researcher's chat with Claude. The developer has the file's identifier, but the request he tried returned only information about the file.

He called the metadata endpoint, `GET /v1/compliance/apps/chats/files/{claude_file_id}`, which by design retrieves metadata without the content. In Anthropic's Compliance API, the bytes come from Download file content:

```
GET /v1/compliance/apps/chats/files/{claude_file_id}/content
```

This endpoint downloads the binary content of a file referenced in chat messages, so adding `/content` to his path gets him the spreadsheet itself. Files that the assistant created via tool use have their own download path, which sits under `generated-files` and takes a `claude_gen_file_id`.